Developers comparing Anthropic's system prompt texts for dose questions will find one with no carve-out for healthcare professionals who ask for work. That text defines its reach another way. An adult asking about their own medicine receives the standard dose as usual, and a question in which no child appears is treated as a question about an adult. These two rules, together with the missing professional exclusion, identify the `<medical_guidance>` text written for Claude Haiku 4.5, which is that model's medication dosing block on the Claude API.